**Worked example: a trade study with nothing connected**

Suppose an engineer must choose among three bracket designs, A, B and C, and asks Claude to "compare these options." The `trade-study-report` skill in Anthropic's Claude for Manufacturing plugin handles requests of this kind by producing a scored comparison and a decision memo. In this hypothetical plant no connector is set up and no CAD backend exists. The skill is built for that condition, since it runs entirely from a filled-in matrix and pasted figures.

*The options.* No variant manifest has come from `design-space-explore`, the skill whose output `trade-study-report` consumes. The engineer pastes the criteria, weights and three options into the conversation, and the skill takes the matrix from there. A document would serve as well. Had the engineer written a manifest by hand with `cad_backend: none`, the skill would accept it as valid and complete rather than as a fallback, per the plugin's `shared/contracts/variant-manifest.md`.

*The analysis.* Simulation results exist for A and B but not for C. The skill directs Claude to score what is analyzed and report the gap for C. Imputing a score for C, such as by borrowing a value from A or B, is ruled out.

*The cost.* With no ERP (enterprise resource planning system) to read from, there is no system cost figure. The engineer supplies an estimate for each design. The skill has Claude price from that estimate and name it as the source, instead of leaving cost unscored. A figure from a document would be handled the same way.

The resulting memo is a draft that the engineer reviews, signs and defends.